**Matching a judge's sentence to its number**

A judge grading a Claude-powered app's answer may return both a score and a remark such as "Cites two sources; balanced." In a `/claude-api hillclimb` results row (`results.jsonl`), the two are stored under separate sibling keys and matched through the metric id `quality`:

```json
{ "grade": {"pass": 1, "quality": 7.2, "verbosity": 3.0},
  "explanation": {"quality": "Cites two sources; balanced."} }
```

Scores go in `grade`, which may alternatively be a single bool or number. Reasoning for judge-kind metrics, which can be left out, goes in `explanation`.